To bring one part of a trial forecast report under a fixed length, tables included, Anthropic's Clinical Trial Forecast skill uses a prompt with placeholders for the report kind, the indication, the asset and the word limit:

```
You are condensing one part of a {{report_kind}} on "{{indication}}" for {{asset}} to a HARD ceiling of {{max_words}} words including tables
```

Whenever an instruction in this prompt conflicts with the style guide inserted above it, the style guide wins. The template is the file `clinical-trial-forecast/prompts/condense_part.md` in the GitHub repository anthropics/life-sciences.